A beekeeping cooperative's hive-analysis tool sends a dummy request every few minutes, day and night. Its maintainer fears that the working environment for Claude's scripts vanishes as soon as it sits idle.

That timer can go. Programmatic tool calling on the Claude API, available on models such as `claude-opus-5-6` with code execution tool version `code_execution_20260120` or later, runs Claude's code in containers that expire 30 days after creation. After about 5 minutes of inactivity a container is checkpointed, and a request carrying its ID within the 30-day window restores it.

The `expires_at` timestamp in the response's `container` field is a shorter rolling value and doesn't show the 30-day limit. The maintainer should therefore record when each container was first returned and count from there. A pending tool call is a separate matter: it times out after about 4 minutes.